"Mobile Responsive Embedding" in the Zoom plugin's Web SDK Embedding guide for Claude wraps the iframe in a centered container capped at 1280px wide. The iframe gets 100% width, 100vh height and a 720px max-height. On screens up to 768px wide, its height changes to account for mobile browser chrome.

```html
<style>
  .zoom-container {
    position: relative;
    width: 100%;
    max-width: 1280px;
    margin: 0 auto;
  }
  
  .zoom-container iframe {
    width: 100%;
    height: 100vh;
    max-height: 720px;
    border: none;
  }
  
  @media (max-width: 768px) {
    .zoom-container iframe {
      height: calc(100vh - 60px); /* Account for mobile browser chrome */
    }
  }
</style>
```